**We're rolling out an LLM gateway for Claude Code. I'm assuming that covers cloud sessions and Claude Tag as well?**

It doesn't cover them. An LLM gateway is a proxy your organization runs between Claude Code and the model provider, and neither Claude Code cloud sessions nor Claude Tag is part of a gateway deployment. The surfaces you can configure for a gateway are the CLI, the VS Code extension, the Claude desktop app, Claude Code GitHub Actions, and the Agent SDK.

If you don't want cloud sessions in use, they can be turned off through Admin console controls.